# Troubleshooting: no switch for all location use in Claude

**Applies to:** Anthropic's consumer products, such as Claude Free, Pro and Max.

**Symptom:** You disabled location use in your privacy dashboard and are looking for a further setting that stops Anthropic from inferring your location at all.

**Cause:** No such setting exists, because location data serves two separate uses in these products. The first is optional collection for product features, such as web search finding local results. The second is mandatory collection for platform security and anti-abuse. The privacy dashboard lets you disable the first use, and doing so has no effect on the second.

**What the mandatory use does:** Anthropic takes your IP address together with other signals and infers a coarse-grained location, meaning a broad area, at the country/region level. It does this to:

- ensure that usage of Claude complies with Anthropic's terms,
- prevent abuse, and
- show you the features available in your region.

**Why it cannot be turned off:** Anthropic states that this use is necessary to protect its users and its business, so it cannot be toggled off.

**Resolution:** Treat this as expected behavior. The dashboard setting you changed disables the use of location data to enhance features like web search, while the country/region inference continues. Anthropic's Privacy Policy has more detail on the mandatory use.